Claude Managed Agents messages appear differently from others in a Safety Case Transcript, the readable message copy used for review in Enterprise Frontier Safeguards (beta). `request.model` reads `claude-managed-agents`, and `response` is `null`. In `request.metadata.user_id` you get the session's ID (`sesn_...`) where your own user ID would otherwise be. Don't parse `request.messages`, since it contains placeholder text and the wording can change.